**How can I mark Agent SDK sessions as starred or archived, and unmark them later?**

Use `tag_session()`, part of the session management functions in the Python Claude Agent SDK since v0.1.51. A tag is one string attached to a session, and its meaning is up to your product: `"archived"`, `"needs-review"` and `"favorite"` are typical choices. To remove the tag, call the same function with `None` in place of the string.

```python
from claude_agent_sdk import tag_session

tag_session(session_id, "favorite", directory=DEMO_DIR)  # set the tag
tag_session(session_id, None, directory=DEMO_DIR)        # clear it
```

`DEMO_DIR` stands for the project directory that holds the session. The current value appears as the `tag` field on the results of `list_sessions()`, which you can filter on. A session holds a single tag, not a list.